**Our team reaches Claude through the Anthropic-managed offering on Google Cloud. What URL and credentials do I use to see the available models?**

On Google Cloud (Anthropic managed), the List Models request goes to `claude.googleapis.com`, with your project ID and workspace ID placed in the URL path. Authentication is a bearer token printed by gcloud:

```bash
curl https://claude.googleapis.com/v1/projects/$ANTHROPIC_GOOGLE_CLOUD_PROJECT/locations/global/workspaces/$ANTHROPIC_GOOGLE_CLOUD_WORKSPACE_ID/invoke/v1/models \
    -H 'anthropic-version: 2026-10-21' \
    -H "Authorization: Bearer $(gcloud auth application-default print-access-token)"
```

Fill in `ANTHROPIC_GOOGLE_CLOUD_PROJECT` and `ANTHROPIC_GOOGLE_CLOUD_WORKSPACE_ID` with your own values. The location segment in this URL is `global`, and the path ends in `/invoke/v1/models`. The shell runs `gcloud auth application-default print-access-token` and inserts the resulting access token into the `Authorization` header.